**Exact-host matching in `allowed_hosts`**

An `allowed_hosts` entry, part of the host list of a Claude Managed Agents cloud environment with `limited` networking (beta header `managed-agents-2026-04-01`), stands for one exact host. The exception is an entry that begins with `*.`. A `web_search` or `web_fetch` tool entry of `docs.example.com` is therefore within `["docs.example.com"]` and within `["*.example.com"]`, yet outside `["example.com"]`. Domain entries on the web tools follow another rule, since each one also covers its subdomains.